Inspecting one federation rule, the Workload Identity Federation (WIF) resource that binds an issuer to a service account, does not require listing them all. Given its `fdrl_...` ID and an OAuth token with the `org:admin` scope, a `GET` request fetches that rule from the Claude Admin API, and a `POST` request to the same address changes it. Updates through the API are limited to rules scoped `workspace:developer` or `workspace:inference`. The address, under `https://api.anthropic.com`, is `/v1/organizations/federation_rules/{rule_id}`.